**Identity providers that sign with ES256, PS256 or EdDSA**

A Claude apps gateway assumes that the id_tokens issued by its OpenID Connect identity provider are signed with `RS256`, and a provider that uses that algorithm needs no extra configuration. One that signs with EdDSA, PS256 or ES256 does not match the assumption, so the gateway has to be told which algorithm to expect. Write it in `gateway.yaml` as the value of `oidc.id_token_signed_response_alg`.